**Q: How big should a prompt edit be? One train case in my Claude app's eval failed spectacularly, and a duller mistake shows up across many.**

A: Scale the edit to how many cases show the behavior, not to how memorable a failure is. The widespread dull mistake justifies the larger change. Rewriting a whole prompt around a pattern seen in one case is the most common way to push the score down during eval hill-climbing (change the app, re-run a fixed eval, repeat). Whatever you propose should cite the traces that motivate it. It should also describe the failing behavior in general terms rather than paste the content of the failed cases into the prompt.